**I thought the "rate" in "rate limit" meant my billing rate, like a price ceiling on the Claude API. Am I off?**

Yes, you've swapped the two kinds of limit. On the Claude API, the one expressed in money is the spend limit: the maximum cost that your organization can incur for API usage in a month. The rate limit concerns traffic. It sets the maximum number of API requests that your organization can make over a defined period of time, such as 60 requests per minute (RPM).

The unit tells you which one you're reading. A figure like $500 USD per calendar month, the cap on the Start usage tier, is a spend limit. A figure in requests per period is a rate limit.